A brand strategist has two jobs this afternoon: thinking through a shaky tagline, and producing a slide deck for a client. She wonders whether the simple conversation window is now outdated. Austin Lau of Anthropic wrote in June 2026 that Claude chat is not the "old" thing. His dividing line: "Chat is for when the output is a thought in your head, and Claude Cowork is for when the output is something you’ll hand to someone else." Claude Cowork is the workspace in the Claude desktop app for delegated tasks. Lau said he still uses chat extensively, to talk through a positioning problem, pressure-test an idea before committing to it, or ask random questions such as why his dog keeps licking the bed. By that rule, the tagline belongs in chat and the client deck belongs in Claude Cowork.